**Why is the library marketplace missing when I list marketplaces? Brand-new Claude Enterprise setup, nothing uploaded so far.**

That's expected. In the Plugins API, the library marketplace shows up in `GET /v1/organizations/plugin_marketplaces` only after something has first been created in it, whether that happened in claude.ai or through the API. Until then, the list leaves it out.

The same endpoint is how you look up a marketplace's ID, a value such as `marketplace_01Lp8uM5qS1yG6tV3aW4kQ7r`, and it works before the marketplace holds a single plugin. You need that ID to filter the plugin list by marketplace or to upload a plugin into a particular one. The call takes an Enterprise Admin API key with the `read:plugins` scope and is available to Claude Enterprise organizations only.